Plugin-dev's skill-development skill warns that when a Claude Code skill's SKILL.md makes no mention of `references/` or `examples/`, Claude doesn't know those resources exist. Its fix is an "Additional Resources" section that lists each file by path with a short description:

```markdown
## Additional Resources

### Reference Files
- **`references/patterns.md`** - Detailed patterns
- **`references/advanced.md`** - Advanced techniques

### Examples
- **`examples/script.sh`** - Working example
```